**How do I make one Terraform module run as a different Claude identity than the rest of my config? I tried `provider =` on the module block.**

Modules select a block with `providers`, a map, while individual resources use `provider`. In Anthropic's Terraform provider for the Claude API, each extra identity gets an aliased provider block of its own:

```hcl
provider "anthropic" {
  organization_id = var.organization_id
}

provider "anthropic" {
  alias           = "research"
  organization_id = var.research_organization_id
  profile         = "research"
}

module "research" {
  source    = "./modules/research"
  providers = { anthropic = anthropic.research }
}
```

The first block uses whatever credential the environment provides. The aliased one uses only the profile from `ant auth login --profile research`, here in a different organization. The `managed-agents/multiple-identities` example in the provider's repository shows the full pattern, including a module used twice.